The backlog for a recipe-costing product used by restaurants holds two tickets: one for chefs who register after finding its connector in the Connectors Directory, another for chefs who arrive through a chat suggestion. The team assumes each entry point needs its own handler.

A single ticket is enough. In sign-up from a connector, part of the signing in with Claude beta, Claude shows a dialog box offering **Continue with Claude** and then sends an authorization request to the product's authorization server. That request is identical no matter which place displayed the dialog box. The team writes one implementation at its authorization endpoint, and it serves every place where the dialog box appears, with no branching on where the chef started.